**The scoping step runs without web access**

The scoping step of Anthropic's Clinical Trial Forecast skill, driven by the `forecast_scope.md` prompt, has no web access, and this is deliberate. Claude is instructed to use only the step's input files (the request, the trial's registry record and any supplied background) and what a specialist already knows. The prompt adds, "Do not narrow early." Later steps widen the evidence from the run's files, and from outside sources when the person allowed them.